The organization admin role and the organization billing role on Claude Platform both block removal from workspaces. A member who holds either role cannot be removed from a workspace for as long as they hold it. These are also the roles with inherited access: admins automatically receive Workspace Admin access to all workspaces, and billing members automatically receive Workspace Billing access to all workspaces.